**Q: My codebase has circular imports. I believe the Claude Code Migration Kit's dependency-map scripts were checked against cycles. Correct?**

Correct, on test fixtures. RUN-NOTES.md records sandbox verification on 2026-06-10 for all three scripts:

- `depmap_python.py` detected a 3-file relative-import cycle as one batch, excluded externals (stdlib and third-party imports), and gave byte-identical output across runs.
- `depmap_ts.mjs` detected an import/export-from/require cycle, excluded bare specifiers, and was deterministic. Its fixture also covered index resolution.
- `depmap_c.py` detected a quoted-include header cycle (bar.h ⇄ foo.h) and excluded system headers.